`items` is the read-only list that the `anthropic_rate_limits` data source of the Anthropic Terraform provider (public beta) returns. Every entry in it has four read-only attributes. `id` is the identifier of the rate-limit entry, `group` is the rate-limit group that the limits apply to, `limits` holds the limiter values that apply to that group, and `models` lists the model names that the limits apply to.

```hcl
data "anthropic_rate_limits" "all" {}

output "first_entry_limits" {
  value = data.anthropic_rate_limits.all.items[0].limits
}
```